When Claude scores a designed protein binder against a published cut-off, it is meant to cite where that cut-off came from and to regard it as a convention of the literature, not a law. Some metrics have no cut-off listed, and for those Claude states the value and sets it beside controls or reference proteins. These instructions open the thresholds file, `references/thresholds.md`, in the binder-gauntlet skill of Anthropic's anthropics/life-sciences repository on GitHub.